Partway through booking a lesson, a language tutoring app's stream dies. The app runs Claude Sonnet 5.6 on a message thread, its booking tool sets `strict: true` to hold inputs to the schema, and part of the tool call had already arrived when an `error` event ended the stream.

On Claude Opus 5.6 and Claude Sonnet 5.6, output that never matches the schema usually comes back from the Claude API as a 200 with `stop_reason: "schema_enforcement_failed"`. A message thread has an exception: a stream that has already sent part of the tool call ends with the `error` event instead. The request is valid. Handle the event like the stop reason by dropping the output and leaving the partial booking call unrun. A resend goes out as a new thread and can succeed, though server tools can run again.